**It worked in a Messages request, so why does the agent reject it?**

A hostname with accented or non-Latin letters can pass in a Messages API web tool filter, because that API accepts Unicode entries even though it advises against using them. The same entry fails when a developer creates or updates an agent in the Claude Managed Agents beta. There, non-ASCII characters are not accepted in a domain at all. The fix is to write the `xn--` Punycode form of the name in `allowed_domains` or `blocked_domains`, the two host lists that restrict `web_search` and `web_fetch`.